**Our refresh worker crashed for ten minutes. When it came back and sent its `max_tokens: 0` request to Claude, did that rescue the cached prefix?**

It did not. Once a Claude prompt cache entry has expired, the next request re-writes the prefix at the cache write price, and a keep-alive request is no exception. Keep-alives only extend an entry that is still alive.

The write price is 1.25x the input price on the 5-minute duration, which is the one your worker was maintaining, and 2x on the 1-hour duration. On either duration, a miss means the whole prefix is billed at that write rate rather than at the much lower read rate.